`sources.reply_mode` is a read-only attribute in the schema of `anthropic_beta_claude_tag_slack_workspace`, a resource of the Anthropic Terraform provider. It reports the settings level that `reply_mode`, the way Claude takes part in a channel, comes from. When the channel stores a reply mode, the level is the channel. With `include_inherited=true` and no stored mode, the level is `default`.